# Exercise: identify the key and say what it reaches in the Compliance API

An inventory of a secrets manager turns up four Anthropic credentials. For each one, decide whether it can call the Compliance API.

**A.** A value that begins with `sk-ant-admin01-`.
**B.** A value that begins with `sk-ant-api03-`.
**C.** A value that begins with `sk-ant-api01-`, labeled as a Compliance Access Key.
**D.** An entry labeled as an Analytics API key.

## Answers

**A works in part.** The prefix marks a Console Admin API key, which an organization admin made on the Admin keys page in the Claude Console. Besides the Admin API, it opens two parts of the Compliance API: the Activity Feed and Safety Cases. The second comes with a condition, since the key has to be created while the Safety Cases API is available.

**B does not work.** This is a Claude API key from the API keys page in the Claude Console. Its purpose is calling Claude models.

**C has the widest reach.** A primary owner or organization owner created it in claude.ai, on the API settings page (**API** under **Organization settings**). This key type is accepted by every Compliance API endpoint other than parts of the Safety Cases API. Its uses include the Activity Feed, chats, files, projects, users, organization metadata, organization settings, and sessions in apps such as Cowork and Claude Code.

**D does not work.** An Analytics API key comes from the same claude.ai page as C, yet it is meant for the Claude Enterprise Analytics API.

Only A and C belong to the two key types that the Compliance API uses. Which of the two an organization creates depends on the Claude product it runs.